A Node backend for a furniture store's design assistant must reach Claude through AWS. The developer is unsure which npm package handles that.

For Amazon Bedrock's `bedrock-runtime` endpoint, Anthropic's TypeScript package is `@anthropic-ai/bedrock-sdk`, whose default export is `AnthropicBedrock`. The constructor accepts AWS keys, a session token for temporary credentials, and a region. Here it calls Claude Opus 4.6:

```typescript
import AnthropicBedrock from "@anthropic-ai/bedrock-sdk";

const client = new AnthropicBedrock({
  awsAccessKey: "<access key>",
  awsSecretKey: "<secret key>",
  awsSessionToken: "<session_token>",
  awsRegion: "us-west-2"
});

const message = await client.messages.create({
  model: "global.anthropic.claude-opus-4-6-v1",
  max_tokens: 256,
  messages: [{ role: "user", content: "Hello, world" }]
});
console.log(message);
```

For Claude Opus 4.6, install with `npm install @anthropic-ai/bedrock-sdk@0`. That is the last major version before API version `2026-10-21`, which models numbered 4.6 or lower don't support on Bedrock.